**Python: an exception from a retry you didn't write**

A non-streaming Claude call in Python can raise an error that came from a fallback model, since the SDK raises whatever error a retry returns after a refusal. The same setup is recognizable by a context block around the call:

```python
fallback_state = BetaFallbackState()
with fallback_state:
    ...  # the request goes here
```

That block supplies state to the beta client-side refusal fallback feature, whose Python class is `BetaRefusalFallbackMiddleware`.